**Zoom Video SDK in Unity: which scripts should call the wrapper?**

Just one, according to the Zoom Plugin, the partner-built Claude plugin for Zoom integrations in the anthropics/knowledge-work-plugins repository. Its Video SDK Unity design guidance says: "Keep wrapper calls behind one Session Manager abstraction." The wrapper in question is the Zoom Video SDK Unity Wrapper, and the Session Manager is the script at the center of the plugin's architecture. In that design, the Unity scene and UI call the Session Manager Script, and the Session Manager Script is the component that calls the wrapper. A UI element that needs something from the SDK therefore goes through the Session Manager instead of calling the wrapper itself.